**The `content` of an error `tool_result`**

In a `tool_result` block with `"is_error": true`, the `content` field holds the error message from a client tool (a tool that your own code runs) that threw an error during execution. The block goes back to the Claude API inside a `user` message, and its `tool_use_id` is the `id` of the `tool_use` block it answers. For a weather service returning HTTP 500:

```json
{
  "role": "user",
  "content": [
    {
      "type": "tool_result",
      "tool_use_id": "toolu_01A09q90qw90lq917835lq9",
      "content": "ConnectionError: the weather service API is not available (HTTP 500)",
      "is_error": true
    }
  ]
}
```